**Decision guide: changing Claude's tools in a running conversation**

Editing the `tools` array partway through a conversation can invalidate earlier reasoning on models with preserved thinking. The request then fails the prefix check, the API's test of whether the content before a thinking block has changed. The Claude API offers beta routes that append the change instead. Four questions pick the route.

**Is the full set of tools known at the start?** Declare every tool on the first request, and mark the ones to be offered later with `defer_loading: true`. Afterward, a system message names a tool in a `tool_addition` or `tool_removal` block. Either `inline-tools-2026-09-15` or `mid-conversation-tool-changes-2026-07-01` works as the beta header. Leave at least one tool undeferred, since a request with only deferred tools can get a 400 error naming `defer_loading`.

**Did a tool turn up later, or did its schema change?** Put its definition inside a `tool_addition` block of a system message, and send `inline-tools-2026-09-15`.

**Did a tool turn up later on a platform that lacks `inline-tools-2026-09-15`?** Append it as the last entry of `tools` with `defer_loading: true`. A deferred tool that nothing refers to yet does not count as a change. Then offer it by name in a `tool_addition` block, under `mid-conversation-tool-changes-2026-07-01`.

**Is an MCP server being connected late through the MCP connector?** Define the server's `mcp_toolset` in a `tool_addition` block. This route takes two beta headers: `inline-tools-2026-09-15`, together with one of `mcp-client-2026-09-15` or `mcp-client-2026-11-21`.